**I've seen "not eligible for ZDR" next to Managed Agents. Is that absolute, or are there exceptions? Same question for HIPAA.**

Zero data retention (ZDR) has exactly one exception, and HIPAA has none. Claude Managed Agents, which is in beta and includes scheduled deployments, is not eligible for ZDR except for self-hosted Managed Agents under Legacy ZDR. It is not eligible for HIPAA, and that status applies to all Managed Agents sub-features, scheduled deployments among them.

Sessions, including those that a scheduled deployment starts on its cron schedule, are stateful resources. Their transcripts persist until you delete them, so finishing a run does not remove its transcript.